Anthropic's recall check on SWE-bench Pro tests whether Claude model comparisons are distorted by models reproducing parts of this public benchmark from training. A model judge found strong signs of recall on some problems, and Anthropic recounted its cost and score comparisons without them. Every comparison kept its direction and every tie stayed a tie. Score gaps moved by less than 2 points, and no cost ratio changed by more than 11% of its value. An effect of recall is still possible, since models might have seen the unflagged problems too.